**Q: Code Review is running fine, so PR Steward is next. Which setting should I begin with, and does it come with a built-in spending cap?**

Begin by setting the repository to **Manual (@claude steward)**. As for the cap, there isn't one by default: PR Steward has no spend limit of its own until you set one. PR Steward is the Claude Ship agent that pushes commits to fix failing checks, merge conflicts, and review comments on GitHub pull requests. It's billed on token usage through your organization's usage credits, apart from your plan's included usage, and turning off usage credits doesn't stop an agent that's on from running and billing. PR Steward is in public beta on Team and Enterprise plans.